Running a Kubernetes cluster yourself means you already have a token type that the Claude API can authenticate: the projected service account token. SPIRE, the SPIFFE reference implementation, does not have to be installed for this, because the token comes from the cluster itself. Using it to call Claude falls under the Kubernetes option of Workload Identity Federation (WIF), which is aimed at self-managed clusters specifically.